An `mcp_toolset` entry in a Claude API request expands into a set of tools whose order the developer does not control. For prompt caching, the entry itself carries the breakpoint field:

```json
"cache_control": { "type": "ephemeral" }
```

The Claude API takes that marker from the `mcp_toolset` entry and applies it to the final expanded tool, so the breakpoint lands on the last tool in the set.